**Q: For the Slack × Claude Managed Agents quickstart, I plan to fill in and save the whole Slack app configuration, Request URL included, and start the server at the end. The order shouldn't matter, should it?**

It does matter, and that plan has it backwards. Slack verifies the Request URL the moment you save it, so the bridge server must already be running at that point. In this quickstart (`managed-agents/slack` in anthropics/claude-quickstarts), the server starts with `bun run dev`, and that has to come before saving the Request URL. If you would like the sequence handled for you, `claude "walk me through setting this up"` reads the project's `skill.md` and goes through the steps in the order that works.